**Unconfigured third-party apps** is a Google Admin console setting at **Security > Access and data control > API controls > Settings**, controlled by the Google Workspace or Cloud Identity administrator. It affects Claude Models on Google Cloud (Anthropic managed) because Google treats the Claude Console as a third-party app. With any value other than **Allow users to access any third-party apps**, Google can block people instead of showing the consent screen. They can't use the Claude Console until the administrator allows it. An administrator who restricts Google services might need to allow it too.